The code-review skill in Anthropic's Engineering plugin (anthropics/knowledge-work-plugins) carries a description in its front matter that lists what triggers it. A pull request (PR) URL or a diff is one trigger. Phrases such as "review this before I merge" and "is this code safe?" are others. The description also names checking a change for N+1 queries, injection risks, missing edge cases or error handling gaps.

```
description: Review code changes for security, performance, and correctness. Trigger with a PR URL or diff, "review this before I merge", "is this code safe?", or when checking a change for N+1 queries, injection risks, missing edge cases, or error handling gaps.
```